Covering a whole subtree in Anthropic Sandbox Runtime (srt) on Windows can be done by naming the directory, whose access control entries are inherited by everything below it. Wildcard entries work differently: they are turned into a list of concrete paths when `initialize()` runs, and a match created afterwards is missed. The walk begins at the literal directory at the start of the entry, even a drive root (`C:\Users*\.ssh\*`) or a share root (`\\server\share\*.pem`), and `**` directly under such a root lists the entire volume. Entries of this kind are srt's glob patterns.